The new messages on a continue request are the only conversation content to send once a Claude API message thread (beta) exists. Usually the first is a `user` message, holding either the next user turn or the `tool_result` blocks that answer a `tool_use` in the previous response. The API makes no comparison with what it already holds. Repeating a message can put it in the conversation twice or cause an error, and opening the list with the previous response returns an error.